**The content that "Streaming thinking summaries" streams**

The title "Streaming thinking summaries" identifies what the user sees in this Claude Platform example from Anthropic: a summary of Claude's thinking. Thinking is the reasoning that Claude does, and the summary is an account of that reasoning. The example displays the summary as it arrives and shows the answer afterwards. Labels in an interface modeled on it can accurately call the incoming text a summary of Claude's thinking.